**Q: I've audited expense reports for years, clicking through them one by one. What would be different in Brex's AI version?**

Anthropic's customer case study describes Brex's intelligent expense auditing, a Claude-powered capability, as an AI-first workbench for finance professionals who review expenses. It does three things proactively: it groups related expenses, it flags policy concerns, and it provides explanations with recommended actions. The study says this makes each review more meaningful and efficient. It contrasts with the earlier status quo that the study describes, in which managers and auditors clicked through numerous expense reports, often without clear context for why their action was required.